**Approving steps yourself in an inherited codebase**

Tomás, a contractor, has just inherited a payments service written by people who left years ago. He doesn't know which scripts have side effects, so he wants to be the one who says yes or no as Claude Code works.

Manual mode fits. A permission mode sets which actions Claude can take without asking, and in Manual mode Claude Code stops and asks before most actions that edit files, run shell commands or reach the network. It is meant for sensitive work and unfamiliar code. Its config value is `default`:

```bash
claude --permission-mode default
```

This setup needs no isolation, so Tomás doesn't have to build a container or turn on a sandbox first. Some actions still run without a prompt, including file reads inside his working directories.